# Troubleshooting: sessions are slow to start on a Claude Code self-hosted runner

**Applies to:** self-hosted environments, in public beta on Team and Enterprise plans, where a runner process executes Claude Code cloud sessions on your hosts. Check the runner's Prometheus series in the order a session moves through startup.

**Was the time spent in the queue?** The histogram `claude_code_self_hosted_runner_session_queue_wait_seconds` (v2.1.346 or later) covers the wait until a poll assigned the session, and supports queue-time alerting without an orchestrator. Sessions still in the queue aren't sampled.

**Was an on-demand runner slow to arrive?** With Claude Code v2.1.330 or later, two series start their clock when Anthropic issues the work order. `claude_code_self_hosted_runner_order_to_registered_seconds` stops when Anthropic accepts the runner's registration, and `claude_code_self_hosted_runner_order_to_first_session_seconds` stops at the first session assignment. A standby runner started by `--min-idle` lacks the second one.

**Are sessions really still initializing?** `claude_code_self_hosted_runner_initializing_sessions` counts sessions between assignment and the session child process's init event. Some may have loaded with nothing to run, such as a paused session opened without a message. `claude_code_self_hosted_runner_ready_idle_sessions` (v2.1.337 or later on runner and child) counts those.

**Which step is slow?** `claude_code_self_hosted_runner_session_init_duration_seconds` is the overall histogram. From v2.1.345, `claude_code_self_hosted_runner_session_init_step_duration_seconds{step}` breaks it into `connect`, `prepare`, `sources`, `branches`, and `launch`, and `claude_code_self_hosted_runner_checkout_hook_duration_seconds{result}` times the `checkout` hook by `ok`, `failed`, or `timeout`.

**Did startup fail outright?** `claude_code_self_hosted_runner_session_init_errors_total` rises when a session fails before init: a checkout hook failure, git prep, a token issue, or a pre-init child crash. Errors from `SessionStart` hooks appear in `claude_code_self_hosted_runner_session_start_hook_errors_total`, one per failing hook execution.